`https://api.anthropic.com/v1/sessions/$SESSION_ID` accepts a `POST` that moves the budget cap, the hard list-priced spend limit, of an existing Claude Managed Agents session (beta `managed-agents-2026-04-01`). The cap can go up or down, provided the new figure exceeds the list cost that the session has already consumed.

```bash
curl -X POST https://api.anthropic.com/v1/sessions/$SESSION_ID \
  -H "Content-Type: application/json" \
  -H "x-api-key: $ANTHROPIC_API_KEY" \
  -H "anthropic-version: 2026-10-21" \
  -H "anthropic-beta: managed-agents-2026-04-01" \
  -d '{ "budget": { "type": "limit", "max_list_cost": { "amount": "4000", "currency": "USD" } } }'
```

This cURL call sets $40.00, since `amount` is in cents. It changes a budget that exists; adding one is possible only at session creation.